**A deny at any level is final in Claude Code settings**

Once any settings level or command line argument denies a tool, nothing at another level can permit it in Claude Code. If an administrator's managed settings deny a tool, passing `--allowedTools` won't bring it back. Tightening does work: you can restrict more than managed settings do by passing `--disallowedTools`. The rule describes how settings files and command line arguments relate to each other, and it doesn't settle whether a deny rule holds over an installed mod.